The fifth spec release of the Model Context Protocol (MCP) was announced as live in Anthropic's Claude changelog on July 28, 2026. According to that entry, the release brings three changes to the protocol: a stateless core, a versioned extensions framework, and hardened authorization. The entry ran under the headline "MCP's fifth spec release lets servers run on serverless and edge infrastructure."